**`notifications/events/active` (MCP Events extension)**

`notifications/events/active` is the confirmation that a Model Context Protocol server sends after accepting an `events/stream` push subscription under SEP-3415, the Events extension proposal created 2026-10-05. It carries `cursor`, `truncated` and the granted `heartbeatMs`, and events then follow as notifications. An invalid subscription (`NotFound`, `Forbidden`, `InvalidParams` or `Unsupported`) gets no confirmation: the server answers immediately with a JSON-RPC error and opens no stream.

```json
{"jsonrpc":"2.0","method":"notifications/events/active","params":{"cursor":"historyId_99840","truncated":false,"heartbeatMs":15000,"_meta":{"io.modelcontextprotocol/subscriptionId":1}}}
```